Some paths may need to count as outside the working directory when the working-directory blocks on reading and writing are applied. Release 0.3.329 of the Claude Agent SDK for TypeScript added a setting for listing them. Only two places supply it, namely `--settings` and host-sent settings. In the `Settings` type it is `permissions.workingDirectoriesExclude`.